Marking a release of Anthropic's TypeScript SDK as breaking is reserved for maintainers. A breaking release is a major version, or a minor one when the version is below 1.0, and it is signaled with a `!` or a `BREAKING CHANGE:` footer. Commit subjects and pull request titles use forms such as `feat(scope):`, `fix(scope):`, `chore` and `docs`. The convention that the anthropic-sdk-typescript `CLAUDE.md` names for all of this is Conventional Commits.